**Q: As a clinical professor, my worry is students who take a call and never write it down. How does the claude-for-legal comms log skill make sure they do?**

It doesn't. Anthropic's `/client-comms-log` skill, in the legal-clinic plugin, lists enforcing log discipline among the things it does not do. The reason given is that if a student doesn't log a call, the skill has no way of knowing the call took place. Its documentation calls log hygiene, the habit of recording every contact, "a clinic-culture problem" and limits the skill's role to making logging easy: the student writes a short entry after a contact, and the skill formats and appends it. Getting students to keep that habit is left to the clinic.